**Say a big storm is heading for a power grid. What does IFS Nexus Black's Resolve do for the utility crews, both beforehand and once they're on site?**

Anthropic's customer story describes Resolve, IFS Nexus Black's AI assistant built on Claude, as working at both stages. It assesses when storms could intensify and identifies which areas face the highest risk of disruption. Utility technicians are then directed to the highest-priority sites, and teams from different utilities are coordinated for a faster response.

At the site, Resolve acts as an extension of an engineer's expertise. It advises on repairs based on image or video capture, and it automatically redirects essential parts.